# Reference card: where each step goes in a Claude stream (Anthropic Java SDK)

Streaming hands over response chunks one at a time, so an application can act on each as soon as it arrives instead of waiting for the whole reply. The table locates each step in both modes. A `MessageAccumulator` is the helper that assembles streamed events into a `Message`.

| Step | Synchronous | Asynchronous |
| --- | --- | --- |
| Start | `client.messages().createStreaming(params)` in try-with-resources | `client.async().messages().createStreaming(params)` |
| Consume | iterate over `streamResponse.stream()` | call `subscribe()` |
| Accumulate | `.peek(messageAccumulator::accumulate)` | `messageAccumulator.accumulate(event)` inside the lambda |
| Continue at the end | code after `forEach` | code after `.onCompleteFuture().join()` |

The asynchronous column, written out with JDK 25's `IO.print`, chains the return value of `accumulate(event)` into text extraction and joins before it reads the message:

```java
MessageAccumulator messageAccumulator = MessageAccumulator.create();

client.async().messages()
    .createStreaming(createParams)
    .subscribe(event -> messageAccumulator.accumulate(event).contentBlockDelta().stream()
        .flatMap(deltaEvent -> deltaEvent.delta().text().stream())
        .forEach(textDelta -> IO.print(textDelta.text())))
    .onCompleteFuture()
    .join();

Message message = messageAccumulator.message();
```

Asynchronous streams also leave a choice of `Executor`. To change it for one call, pass it as the second argument of `subscribe`. To change it for the client, set it on the builder:

```java
Executor executor = Executors.newFixedThreadPool(4);
client.async().messages().createStreaming(params).subscribe(
    chunk -> IO.println(chunk), executor
);

AnthropicClient configured = AnthropicOkHttpClient.builder()
    .fromEnv()
    .streamHandlerExecutor(Executors.newFixedThreadPool(4))
    .build();
```

**Warning.** Keep a bounded `streamHandlerExecutor` separate from `completionExecutor`, which sets the executor that starts async requests and processes their responses. Each async stream keeps a thread until it ends, so with a shared bounded pool a few streams could take all the threads and delay every other async call.